**In the Java SDK I went hunting for some AWS-specific client class for Claude Platform on AWS and came up empty. What am I missing?**

In Java you build `AnthropicOkHttpClient` and give its builder an AWS backend. The backend class is `AwsBackend`. To get it, add the dependency `com.anthropic:anthropic-java-aws` beside `anthropic-java`, and keep the two at the same version.

```java
import com.anthropic.aws.backends.AwsBackend;
```

```java
AnthropicOkHttpClient.builder().backend(AwsBackend.fromEnv()).build()
```

The resulting client talks to Claude Platform on AWS, which is Anthropic-operated access to Claude through AWS infrastructure and is distinct from Amazon Bedrock. The platform requires an AWS region and a Claude workspace ID, with no default for either, so set `AWS_REGION` and `ANTHROPIC_AWS_WORKSPACE_ID`. Model IDs stay bare, for example `claude-opus-5-6`.